**Q: My understanding is that once a plugin marketplace syncs from GitHub, nobody can upload Plugins into it. Is that so, and how do I tell which kind I have?**

That is correct. Each item from the Anthropic Terraform provider's `anthropic_beta_plugin_marketplaces` data source has a `source` attribute saying where the marketplace's Plugins come from. A value of `manual` means they are uploaded. The values `github`, `gitlab` and `public_git` mean they are synchronized from the Git repository the owner connected, and nothing can be uploaded into such a marketplace.

The value `directory` refers to Anthropic's own catalog, which this API does not list. If a stored value is one the API does not yet name, it is returned as stored.